**Our measuring budget for a Claude API latency search is down to the reserve. Do we just write up and quit?**

Stop searching, but use the reserve. Budget or time reaching the amount held back is one of three endings after which the closing stages still run: choosing the two results, removing each kept change once, and the final re-run.

The other two endings are the latency target being met and the plan being done. "Done" has a specific meaning in a measured latency search on an eval: every lever in the plan has a measurement, the sweep of model, effort and thinking has run, and the combinations of changes have run too.